**Q: I want our Claude brand skill to actually stop off-brand work, not politely recommend fixes that people ignore. What do I need to say?**

Define the failure case in your prompt. When you ask Claude Cowork to build a skill such as /on-brand from your brand docs, include an instruction like "refuse off-brand patterns with a short reason." That clause is what makes the skill enforce your rules rather than suggest them. Keep the part about the reason, because it has a separate purpose: the explanation teaches whoever gets refused. A colleague in marketing who asks for an off-brand pattern sees why it was turned down, not only that it was.